**Every Claude agent I sketch ends up as "send request, look at why it stopped, execute functions, send again." Is there something in the SDK that just does that cycle?**

Yes, the tool runner, which is part of the beta messages client in the Claude SDKs. The cycle you describe is the agentic loop: call the API, check `stop_reason`, run the tools Claude requested, append their results, and repeat. The tool runner performs all of it. Your share shrinks to three things. You write each tool as a function, you hand the list of functions to the runner (in Python, `client.beta.messages.tool_runner()`), and you collect the final message after the loop has finished. A calendar agent, for instance, supplies a create function and a list function, then reads Claude's closing reply.